What does membership in a given Claude Enterprise group actually grant? The group record answers only partly, because its `role_ids` field holds the IDs of attached custom roles, and those still have to be resolved to names and permissions. The Admin API custom role endpoints do the resolving. Be ready for a 404 on an ID whose role belongs to another organization under the same parent, since the group spans the parent while role catalogs stay with individual organizations.